**Q: We run workers in several regions. How can I pull the region out of a Zoom RTMS server URL, and what should I do with it?**

Parse the hostname, split it on the hyphen, take the second piece and strip the digits. The Zoom plugin in Anthropic's knowledge-work-plugins repository gives this snippet in its RTMS webhooks reference:

```javascript
// Extract region from server URL
const hostname = new URL(serverUrl).hostname;  // rtms-sjc1.zoom.us
const region = hostname.split('-')[1].replace(/[0-9]/g, '');  // sjc
```

The server URL is the WebSocket signaling address that Zoom sends in `server_urls`, and it contains an airport/region code such as `sjc` for San Jose, California. For production, the plugin recommends routing webhooks to workers in the same region as the Zoom server.